Sometimes exec variance slides are needed before anyone has built the variance workbook. Claude Cowork can handle that case by taking the actuals directly from the general ledger, and the connector that does this is NetSuite. A team that already has its workbook can leave NetSuite unconnected, since it is an optional part of the slide-building setup.